A vendor-published MCP server earns a system Tier 1 reach in the Claude for Manufacturing plugin without making it one of the four supported connectors. For such systems the work is divided: `onboarding` mentions the possibility at Step 12, and `custom-connector` does the adding if the plant decides to go ahead. The steps for adding them are working material for `custom-connector`, not text for `onboarding` to quote. Two systems are handled this way, Onshape and Limble CMMS.